**`billing_error` on the primary thread with async tools**

`billing_error` is one of the stops that can occur on the primary thread of a Claude Managed Agents (beta) session with async tools. It doesn't block scripts in general: their new calls can run, and the next message that you send leaves the scripts open. One caveat concerns permissions. Under the `auto` permission policy, a call can be denied because of the error, so a script's call isn't certain to run after this stop.